**Fields to parse after reading a review notice**

Code that handles a 200 response from `GET /v1/compliance/review/notices/{notice_id}` in the Claude API parses a JSON object describing one message from Anthropic to an organization. In the example response, the keys are `type`, `id`, `organization_id`, `case_ids`, `kind`, `message`, `created_at` and `respond_by`. The endpoint is Get Review Notice, one of the beta Compliance endpoints, and the object with these keys is a `BetaComplianceReviewNotice`.